**Finding the files a user added to a project**

Files added to a project in Claude Desktop on third-party (3P) are stored by default in the user's home directory rather than in the application-data directory, provided the app version qualifies. Version 20.3155.0 and later versions qualify. From version 19.56994.0, the location also applies where project chats are on. In those cases, look for the project's folder under `~/Claude/Projects/`.